When Lukas moved his team's Python reporting agent to a new build server, he copied the configuration unchanged, including a hard-coded location for the command-line tool. The agent now refuses to connect, and the error prints a file path he recognizes from the old server.

The Python Claude Agent SDK runs the Claude Code CLI as a subprocess, and the `cli_path` setting in `ClaudeAgentOptions(cli_path=...)` tells it exactly which file to use. If that setting points at a missing file, the SDK raises `CLINotFoundError` and includes the configured path in the message:

```
Claude Code not found at: /your/configured/path
```

Seeing a path in the message tells Lukas that his own setting is in play. He confirms that the file exists at that location on the new server and that it is the `claude` executable, then updates `cli_path` to match.